**`inline` JWKS mode**

`inline` is the `jwks.type` in which you give a Workload Identity Federation issuer's public signing keys to Claude Platform yourself:

```json
{ "type": "inline", "keys": [...] }
```

`keys` holds the array of JWK objects taken from the JWKS document, without the wrapper object. Anthropic makes no outbound request and uses `issuer_url` only for comparison with the JWT's `iss` claim. The mode suits air-gapped environments, self-managed Kubernetes clusters with cluster-internal issuer URLs, and cases where you want explicit control over key rotation.